The environment service key, `ANTHROPIC_ENVIRONMENT_KEY`, grants a self-hosted worker in Claude Managed Agents (beta) two abilities: polling the work queue of its environment and submitting results back to sessions. Its proper home is a secrets manager. Environment files and sandbox images are the wrong places for it. Whenever you suspect that the key has been exposed, rotate it immediately. A worker that uses Managed Agents through a cloud platform authenticates with that platform's credentials instead of this key.